Between 5 and 10 specific harms arising during or shortly after the intervention must appear in a protocol written with Anthropic's clinical-trial-protocol skill (anthropics/healthcare). A drug trial covers common adverse events with frequency, severity and a citation, as in the skill's example "Nausea 60-70%, mostly Grade 1-2 (Smith et al., NCT01234567)", plus serious adverse events and graded organ toxicities. A device trial covers infection rates, bleeding, malfunction rates and immediate complications. Blood draws, imaging contrast and biopsies contribute study-procedure risks. Claude places this list under Immediate Risks in the Known Potential Risks subsection.